`createRenderer` is the call that begins a raw video subscription in the recording-bot example of the Zoom plugin's Meeting SDK Linux guide. It receives the address of an `IZoomSDKRenderer*` and a new `VideoRecorderDelegate`, the class that handles incoming frames. The renderer is then set to 720p with `setRawDataResolution` and attached to one participant, identified by `user_id`, with `subscribe`.

```cpp
IZoomSDKRenderer* video_renderer;
createRenderer(&video_renderer, new VideoRecorderDelegate());
video_renderer->setRawDataResolution(ZoomSDKResolution_720P);
video_renderer->subscribe(user_id, RAW_DATA_TYPE_VIDEO);
```